A circuit-board inspection tool prefers a failed request to a shrunken photo, so it marks images with `"oversized_image": "error"`. After the team named backup models for declined requests, they wondered whether a photo could pass on the first model and be too large for the second.

Server-side fallback, the Claude API beta using the `fallbacks` field and the `server-side-fallback-2026-07-01` header, settles this up front. Such images are checked against every model in the list. When the check fails, the target size in the error fits all of the listed models, so resizing the photo to that size once is enough.

With `"fallbacks": "default"`, the refusal's category picks the model instead. Default routing drops any model that would resize the image, which removes it as a backup.